**Q: The Claude Tag dialog for connecting a new Slack workspace wants a pairing code. I wrote "@Claude connect this workspace please" in a channel we share with another workspace and have no code. What should I have done?**

Change both the message and the channel. The message must contain the command with no other text:

```
@Claude connect
```

Send it in a channel of the new Slack workspace, either as a new top-level message or in a thread where Claude isn't already working. Choose a channel that belongs to just that workspace, because Claude can decline to reply in guest and shared channels. Claude then sends you the pairing code, which you paste into the dialog opened by **Connect new** under **Connected workspaces**.